# Timeline: a user keeps talking while a script works

The sequence below is one way a session can unfold in Claude Managed Agents with async tools (beta, header `managed-agents-2026-04-01`), where the agent makes tool calls from scripts. A user has asked for a scan of many log files.

1. **The agent starts a script and does nothing else in that response.** It now waits, as it also would after a response with no tool use. Had the script failed to start, or had the response been cut off, the agent would have continued at once.
2. **The script prints its first findings.** Output ends the wait. A script ending or a message arriving would do the same, and a call becoming an MCP Task can too.
3. **The user writes, "Skip the staging logs."** The agent reads the message while the script is still open, so the turn continues. Unless a stop intervenes, a turn lasts until no script is open, and the limits on a turn go on counting through every message it spans.
4. **A subagent replies.** This counts as a message from inside the session, a category that also includes a follow-up from the primary thread and the notice that a workflow run ended.
5. **The script prints far more than the agent has read.** The server can pause scripts in this situation. All of that output also counts toward limits that are measured over the script's entire life, as do the results of its calls.
6. **The script ends and the agent reads the remainder.** Once the agent waits with no script open and nothing unread, the thread goes idle with `end_turn`. An interrupt from the application at an earlier step would have produced the same stop reason.